**A customer who doesn't pass the eligibility check**

Most clients of a 3D-printing quote assistant have had their retained Claude conversations directed to an S3 bucket, but one small workshop turned out not to qualify. The developer, whose product runs on Amazon Bedrock, starts sketching a spare bucket for the workshop and wonders whether her own team must review its cases.

Neither is how an Enterprise Frontier Safeguards (EFS) platform works. For an end customer who is not eligible for EFS, the data is stored in Amazon's storage, and Amazon reviews the Safety Cases. The choice between a platform-held and a customer-held bucket and KMS key, where the holder also does the reviewing, exists only for eligible end customers. EFS should be on only for eligible customers' Bedrock projects, so it stays off for the workshop.